While reviewing a pull request at an insurance software firm, Dmitri notices that a teammate deleted one line from the Bedrock setup: `workspace_id = "default"`. He wants to know whether merging it will disturb the existing agents.

It won't. With `platform = "bedrock"` in the Anthropic Terraform provider, `workspace_id` holds the Amazon Bedrock project ID instead of a `wrkspc_...` workspace ID. Its value is either a `proj_...` ID or `default`, and `default` is used when the argument is unset. Adding or removing `workspace_id = "default"` therefore changes nothing.

A named project looks like this:

```terraform
provider "anthropic" {
  platform       = "bedrock"
  aws_region     = "us-east-1"
  aws_account_id = "123456789012"
  workspace_id   = "proj_example"
}
```

Dmitri should still read any `proj_...` value closely in review, because the provider doesn't check that the project exists.